**How the Claude Science desktop app authenticated with Anthropic**

To authenticate with Anthropic's servers, the standalone Claude Science desktop app relied on token credentials, specifically OAuth tokens. Anthropic reserves OAuth authentication for people who have purchased a Claude Pro, Max, Team or Enterprise subscription plan. Access to the desktop app ended on December 16, 2026 (January 8, 2027 for Enterprise), and Claude Science is now part of Claude.